`Betas` is the property that lists beta flags on the beta version of `MessageCreateParams` in the Anthropic C# SDK. It appears in the minimal beta request to the Claude API, where user messages are built with `BetaUserMessageParam` instead of `UserMessageParam`. Replace `<beta-flag>` with the flag for the feature being used.

```csharp
using System;
using Anthropic;
using Anthropic.Models.Beta.Messages;

AnthropicClient client = new();

var response = await client.Beta.Messages.Create(new MessageCreateParams
{
    Model = "claude-opus-5-6",
    MaxTokens = 4096,
    Betas = ["<beta-flag>"],
    Messages = [ new BetaUserMessageParam { Content = "..." } ],
});

Console.WriteLine(response);
```